**Q: I've run segmented networks for years. Where does segmentation fit when isolating AI agent workloads?**

Anthropic's guide "Zero Trust for AI agents" ranks network segmentation as a backstop and makes identity-based isolation the primary control. Segmentation can still reduce blast radius and noise. Its weakness is that an attacker who can reach a segment boundary will pivot through it if the services on the other side accept any caller from that network. The guide's instruction is to enforce isolation at the receiving end: every workload carries its own cryptographic identity, and each service accepts connections only from the specific callers its policy names.